**Design note: one RFC shape for every tech lead**

*Problem.* Architecture review loses time to formatting when RFCs (design proposals) arrive in different shapes. Design docs also tend to begin as a paragraph in a Slack thread or a notes file, far from a reviewable draft.

*Base.* We build on Claude Cowork and the Engineering plugin. The plugin covers standups, code review, architecture decisions, incident response and technical documentation, and works either standalone or alongside existing tools. Its `/system-design` skill drafts the RFCs.

*Shared context.* A project created from the RFCs folder keeps the template, the review checklist and the team's writing conventions attached.

*Customization.* A plugin skill is only a starting point. After a successful drafting task, a few minutes of conversation either edit the skill or save the task as a new one:

```
Make what we've done in this task so far into a skill, or edit the /system-design skill with my feedback.
```

The customized skill carries our template, our prior-art sources and the questions reviewers always ask. Sharing it with teammates gives every RFC the same shape, so review time goes to the decision.

*Automation.* A scheduled task turns new one-pagers into first drafts. It can be created by asking Claude or by opening Scheduled in the sidebar. The request reads:

```
Set up a scheduled task for weekdays at 9am: check RFCs/inbox for new one-pagers, run /system-design on each one, and write the structured draft to a numbered folder under RFCs/.
```